The Federal Register API accepts `conditions` parameters that narrow its results. The Regulatory Source Catalog of the reg-feed-watcher skill, part of Anthropic's regulatory-legal plugin, lists three of them:

```
conditions[agencies][]=<slug>
conditions[publication_date][gte]=<YYYY-MM-DD>
conditions[type][]=RULE|PRORULE|NOTICE|PRESDOCU
```

The first filters by agency slug, the second by publication date, and the third by document type, whose values are RULE, PRORULE, NOTICE and PRESDOCU. The catalog calls the API well documented and points to federalregister.gov/developers/documentation/api/v1.